**Picking the Right Model (Code with Claude workshop)**

"Picking the Right Model" is an Anthropic Code with Claude workshop stored in `rightmodel/` of the GitHub repository `anthropics/cwc-workshops`. Participants use a Claude Code skill to audit an LLM eval suite, meaning a set of evaluation tests for a large language model. The skill then sweeps that suite across models and across inference parameters (extended thinking, effort) to find the configuration with the best quality-per-dollar and quality-per-second.